Credibility and compliance with legal standards both depend on proper attribution in a legal summary. With Claude, a developer addresses this in the prompt by asking the model to cite, accurately, every legal point it refers to. The result is simpler for legal professionals to check and confirm. Among the key indicators for choosing Claude for legal summarization, this one is the need for precise citations.